**Asking a TypeScript Agent SDK session what it supports**

A list of models (`ModelInfo[]`) comes from `supportedModels()`, commands (`SlashCommand[]`) from `supportedCommands()`, agents (`AgentInfo[]`) from `supportedAgents()`, and account details (`AccountInfo`) from `accountInfo()`. Context usage, at `'summary'` or `'full'` detail, comes from `getContextUsage(opts?)`. The full initialization result is returned by `initializationResult()`, and a fresh one after a transport gap by `reinitialize()`. All of these live on the `Query` object that the TypeScript Agent SDK's `query()` returns.

```typescript
// q: Query
const commands = await q.supportedCommands();
const usage = await q.getContextUsage({ detail: "summary" });
```